Backend services at a 3D printing marketplace are written in Rust, Go and C#, and each team wants a local check that spots duplicate host rules before sending them. Their first shared spec used one set of field names and compared host lists position by position.

The spec needs two corrections for the Claude Tag API, a beta for Claude Enterprise organizations only. First, a Bundle's domain entry (a rule that allows or blocks hosts) has SDK-specific names: `match` is `Match` in C# and Go and `request_match` in Rust, and `action` is `Action` in C# and Go. Second, those two fields determine a duplicate, and the order of the lists in `match` doesn't matter. An entry with the same action and the same lists in another order is refused with status `409` and code `domain_already_exists`.